A finance director is signing off on every pricing exception that an automated negotiator proposes, and the pile keeps growing. He is unsure whether to raise its limits or add another check. The health insurer Curative had the same problem with Gwen, its provider-contracting agent, which for a long time faced a big approval queue.

Curative uses a rate reviewer, a second agent running on Claude Sonnet. When Gwen wants to exceed its standard rate template, it writes out why, and the reviewer decides whether the rate makes sense. Anthropic's November 10, 2026 article reports that the reviewer clears about two-thirds of Gwen's requests, and anything non-standard goes to CEO Fred Turner for approval.

Turner's assessment: "Having a second agent review rates worked better than just giving Gwen more authority."